**Q: We pinned models when we deployed Claude Code on Amazon Bedrock. Now we're ready for a newer version. How do I move everyone over?**

Update the pinning environment variables and redeploy. The procedure is the same on any third-party deployment of Claude Code with pinned models.

Four variables hold the version-specific IDs, one for each model alias:

- `ANTHROPIC_DEFAULT_OPUS_MODEL` for `opus`
- `ANTHROPIC_DEFAULT_SONNET_MODEL` for `sonnet`
- `ANTHROPIC_DEFAULT_HAIKU_MODEL` for `haiku`
- `ANTHROPIC_DEFAULT_FABLE_MODEL` for `fable`

Replace the value for each model you're upgrading with the new version's ID in your provider's format. To move `opus` to Opus 4.8 on Bedrock, the new value is:

```bash
export ANTHROPIC_DEFAULT_OPUS_MODEL='us.anthropic.claude-opus-4-8'
```